**Where an answer could have come from**

Hugo coordinates volunteers for a food bank and asks Claude to draft a reminder about Saturday's shift schedule. He finished that schedule an hour ago in his own notebook and never shared it, so the draft lacks the names and times he expected.

One principle explains the gap. Everything Claude knows about the world was either baked into the model during training or is part of the current context. Hugo's handwritten schedule is in neither place. The fix is to make it part of the current context by typing the names and times into his conversation with Claude. For more on where Claude's answers come from, he can read "How context affects Claude's performance and cost" in the "Going deeper" part of Claude Academy's "How AI works" collection.